**A pod that looks healthy but skips the forward proxy**

A tunnel client that never received the forward proxy's address goes straight to Anthropic and still logs `relay authenticated`. In a Claude Enterprise MCP tunnel on Helm, such a pod loses its connection as soon as the egress policy or the network team closes the direct route. Keep the route open until every pod is confirmed to use the forward proxy. The tool that exposes the difference is the tunnel client's `doctor` command, run per pod (substitute your install name for `mcp-tunnel` if it differs):

```bash
kubectl -n mcp-tunnel exec <pod> -c tunnel-client -- \
  /tunnel-client doctor --config /etc/tunnel-client/config/tunnel-client-config.yaml
```